An expiry alert at a construction-planning software company is set to fire 30 days ahead for every certificate it tracks. One of those entries is the signing authority that an engineer created so claude.ai could reach the private project schedule server.

Thirty days is too late for that entry. With an MCP tunnel in Claude Enterprise and the **Your own CA** option, you create the certificate authority (CA) and give it to the stack's setup component. The OpenSSL command for this option passes `-days 1825`, so the CA lasts 5 years. You are the one who replaces it, and the replacement has to happen more than 90 days before the expiry date. The engineer should move the alert so that it fires well ahead of that 90-day mark, leaving enough time to complete the replacement.